**Allowing about 1 MB more for auto mode requests**

Up to roughly 1 MB of extra size can come with a Claude Code request that includes the `safeguards` field, which auto mode sends for its server-side checks. An LLM gateway that caps request size needs room for that increase. Operators should review those caps whenever developers report a size error, such as the message `Request too large`.